Waiting for a plugin marketplace to report a synchronization result can go on forever if nothing will ever be synchronized. In the Claude Enterprise Plugins API, a marketplace that is not synchronized shows `null` in `last_sync_ended_at` and `null` in `last_sync_read_sha`. A polling script should therefore read the `source` field before it starts. When `source` is `manual`, no synchronization attempt ever takes place and `sync_status` remains `null` permanently.